An engineering director, Mei, wants her morning summary to land in one dedicated Slack channel under a predictable heading. She also doesn't want yesterday's summary in that channel treated as news to report today.

The daily-brief quickstart in `anthropics/claude-quickstarts`, a scheduled agent on Claude Managed Agents, covers this in the Destination section of its template `preferences.example.md`:

```
## Destination

- Post to Slack channel `C0345678912` (#example-brief). Do not read it as a source.
- One post per weekday, titled "Daily brief, <weekday> <month> <day>".
```

The section names a single channel to post to and tells the agent not to read that channel as a source. It also asks for one post per weekday with that title pattern. Mei replaces the placeholder `C0345678912` (#example-brief) with her own channel's ID and name.